A meal-delivery company's support bot puts retries on a job queue that occasionally delivers the same job twice. After Claude refuses a request in a message thread, the first delivery resends it to another model with the refusal's credit token and succeeds. The duplicate delivery fails with a 400 `invalid_request_error`:

```text
fallback_credit_token: has already been redeemed; retry without it
```

The token comes from fallback credit, a beta Claude Platform feature (header `fallback-credit-2026-07-01`) that avoids paying to cache a conversation twice when a refused request moves to another model. A token from a message thread works once. The first delivery used it up, so the second has nothing left to redeem.

If the bot still needs to make that request, it should retry without the token. Resending the same token again won't help, because it has been spent.